A teacher named Olena heard that Claude's desktop app can call custom tools. She opened the app, looked through the interface, and saw no controls for them at all, so she suspects her installation is broken.

That absence is expected in Claude for Desktop. The interface elements for the Model Context Protocol (MCP), the standard that lets servers offer tools to the app, only appear when at least one server is properly configured. Servers are added in `claude_desktop_config.json` under the `mcpServers` key:

```json
{
  "mcpServers": {
    "weather": {
      "command": "uv",
      "args": ["--directory", "/ABSOLUTE/PATH/TO/PARENT/FOLDER/weather", "run", "weather.py"]
    }
  }
}
```

This example registers a Python weather server launched with `uv`, and the placeholder must be replaced with the absolute path to the server's folder. Olena creates the file if it is missing, saves it and restarts Claude for Desktop.